**Q: I have the Developer hat on our team, not Admin. Can I still get Linked billing set up myself, and is anything else blocking?**

Not without the Admin role. Linked billing, the beta that lets customers pay for Claude usage in your product through their own Claude organization, requires Admin in your Claude organization for every setup step in the Claude Console.

Check two more things first. Your back end needs an identity provider that issues short-lived tokens, which it uses through Workload Identity Federation to prove who it is. Your organization must also pay Anthropic directly for API usage, with either prepaid credits or invoiced billing. If your organization is billed through a cloud marketplace, it can't bill customers with Linked billing.